Before approving a refactor, an engineering manager at a property-management firm wants evidence. Her team proposes taking a long tenancy rulebook out of their agent's system prompt and letting the agent look up rules only when needed. How much could that shrink each request?

The Claude Cookbook's cost optimization guide, published August 9, 2026, gave a measured case on the Claude API. Its insurance claims agent began with a prefix (system prompt, a tool recap, twelve tool schemas and the claim message) of 13,462 tokens, including an underwriting manual of about 11K tokens. Moving the manual to a `read_manual` tool cut the prefix to 2,517 tokens, saving 10,945 tokens as measured by `client.messages.count_tokens`.

The manual then cost a tool turn when needed. A smaller prefix does not guarantee a cheaper task, so her team should confirm the result on its own eval.